A construction company's systems administrator, Farida, gets a ticket about who on staff can use Claude inside Excel and Outlook. She has been answering such requests by messaging individuals to install or remove things themselves, and she wants to handle them centrally.

The Microsoft 365 Admin Center is the place for this. Admins can manage member access to the Claude for Excel, Claude for PowerPoint, Claude for Word, and Claude for Outlook add-ins there.

A second control answers a narrower question, namely whether Claude may read from one app and make changes in another. Team and Enterprise organization owners set that under Organization settings, Products, Office Agents, with the toggle "Let Claude work across apps". Since Farida's ticket concerns access to the add-ins themselves, she handles it in the Microsoft 365 Admin Center.